**Diagnosing constant cache writes with incomplete reads**

A Claude API application may report cache writes on each call while its cache reads never grow to the size of the prefix that the calls share. If the application uses top-level `cache_control` (automatic caching) and its prompts end in one-off content, this pattern points to a breakpoint placed after that content. The requests keep paying the write premium for text that is never reused. The pattern appears in the response's `usage` object as recurring `cache_creation_input_tokens` alongside a `cache_read_input_tokens` value that falls short of the shared prefix.